A property-management firm is retiring an old server that links Claude to tenant repair-request tools. The cutover plan says: "9:00, remove the old address from the approved list; 9:01, old link is dead." The developer wants to confirm that second line.

The second line cannot be relied on. The link is an MCP tunnel in Claude Enterprise, and the approved list is the organization's Claude IP allowlist. Anthropic checks a tunnel client's address when the client connects. For a tunnel client that is already connected, an allowlist change takes effect at its next connection, which happens within 24 hours.

The old server may therefore keep its connection for up to a day after the edit. At its next connection, the missing address makes the tunnel client log `HTTP 403 Forbidden`. The plan should allow up to 24 hours for the change to apply.